On-demand compaction, which Anthropic announced on September 14, 2026 in beta on select models on the Claude API, lets an application keep recent turns word for word after the summary. The summary is a signed compaction block that the application sends first on later requests, in place of the messages it covers. Recent turns can follow it unchanged.